**"The same configuration plans differently" in the Anthropic Terraform provider's REVIEW.md**

"The same configuration plans differently" is the class of breaking change in the Anthropic Terraform provider's REVIEW.md for cases where an unchanged configuration produces a new plan. It has three parts. Replacement is forced, because `RequiresReplace` was added, its condition was widened, or `ModifyPlan` requires it. An update appears, or a diff never converges, because a default was added, changed or removed, `Computed` was dropped, or normalization changed. Or the resource's `Read` turns the same API response into different state.